**When a stored effort level survives an agent update**

A Managed Agents agent on Amazon Bedrock keeps its existing effort level through an update when three things hold: the update leaves the effort setting out, it sends the same model ID that is already stored, and the model still accepts the stored level. Effort here means how hard Claude works on each inference call. In the Anthropic Terraform provider, this behavior belongs to `model.effort` on the `anthropic_beta_bedrock_agent` resource.